The Anthropic C# cloud platform clients (Bedrock, Bedrock Mantle, Foundry, Google Cloud, AWS and `AnthropicVertexClient`) settle how they authenticate at the moment they are built, and most use the `Authorization` header for it. Releases of these packages that depend on v13 of the `Anthropic` package ignore any `ApiKey` or `AuthToken` set through `WithOptions`. Using a different key with `AnthropicAwsClient` requires a new client, built with `ApiKey` set in `AwsClientOptions`.